**How do I set a plugin's org-wide installation setting in Python?**

*I see how groups are targeted by ID in the Claude Enterprise Plugins API. What do I pass in the Python SDK to target everyone?*

Pass the string `"organization"` as the target, which is the first argument. This example sets the organization-wide value to `required`:

```python
client = anthropic.Anthropic()

setting = client.organization.plugins.installation_settings.update(
    "organization",
    plugin_id="plugin_01Hq3vX8kZcN2mB7pR4tY9wL",
    installation_preference="required",
)

print(f"plugin_id: {setting.plugin_id}")
print(f"installation_preference: {setting.installation_preference}")
```

The object you get back includes `plugin_id` and `installation_preference`, which the last two lines print. An installation setting controls who can use an organization-owned plugin, and changing it calls for an Enterprise Admin API key. The `write:plugins` scope covers this step.